Opening and saving the files attached to a Gmail message is possible for Claude in Claude Desktop, with a limit of 12 MB per attachment. The app must be version 19.56994.0 or later. In a deployment on third-party inference, an administrator provides the feature by adding Google's remote Gmail MCP server as a managed server, meaning that it has its own entry in `managedMcpServers`.